**Decision guide: Anthropic-hosted or self-hosted environments for Claude Code**

An organization adopting Claude Code cloud sessions can use Anthropic-hosted environments or run Claude Code on its own infrastructure. Anthropic's enterprise guide to securing coding agents (November 23, 2026) ties the choice to whether a control must be locked, meaning developers can't change it.

**If a standard starting environment is enough,** Anthropic-hosted environments provide it. Organization Owners use the Cloud environments page to create shared environments whose settings members can't change, and they select one as the organization's default.

**If developers must not run under their own environment settings,** Anthropic hosting doesn't enforce that, because developers there can still create personal environments configured as they choose. The locked option for containment is to run Claude Code on infrastructure the organization operates.

**If every session must obey one network limit,** use self-hosted environments, which are in public beta. The organization's own network boundary then limits where sessions connect. An organization-wide allowlist does not exist for Anthropic-hosted environments.

**If the organization stays on Anthropic hosting,** check how its managed settings are delivered. Three routes exist: server-managed settings from the Claude admin console, an MDM or OS-level policy, and a managed settings file. Server-managed settings are the only route that reaches Anthropic-hosted cloud sessions, so a rule kept only in an MDM profile or a file won't apply there.

**Before a wide rollout,** the guide recommends a pilot on one repository. Its controls are meant to work as layers, each covering what the others miss, and the pilot shows how they hold up in the organization's environment.